**Two ways to point a run at an agent**

An invoicing startup has saved its bookkeeping agent's identifier in a config table. One engineer also saved a version value beside it, and the team is unsure what the call that starts a run will accept.

For Managed Agents in the Anthropic Python SDK, `client.beta.sessions.create` (beta namespace) accepts both shapes in its `agent` parameter. The short form is the plain ID:

```python
session = client.beta.sessions.create(
    agent=agent.id,
    environment_id=environment.id,
    async_tools={"type": "enabled"},
)
```

The longer form is an object that names the ID and the version together:

```python
agent={"type": "agent", "id": agent.id, "version": agent.version}
```

Agents are versioned, and the object form is the one with a place for the version that the engineer stored. In either shape the agent must already exist, having been made earlier with `client.beta.agents.create`.